Choosing the right public key is part of verifying the signed JWT that names an agent in self-hosted Claude Managed Agents. An MCP server or gateway should refuse any request whose token signature does not verify under a key from the issuer's key set, using `RS256` for an RSA key. With the issuer `https://agents.example.com`, that set is at `https://agents.example.com/.well-known/jwks.json`, unless the server's `jwks_uri` setting points to another URL. Within the set, the correct key is the one whose ID equals `kid` in the token's header.